`guest_policy` is a Claude Tag setting that governs what Claude does in a Slack channel while a Slack guest is in it. It has three options: `allow`, `channel_only` and `restrict`. The nearest settings level that sets it decides which one applies. In the Anthropic Terraform provider, the `anthropic_beta_claude_tag_slack_workspaces` data source reports it as a read-only nested attribute at `items.settings.guest_policy`, with one nested attribute per option.